**Q: Self-hosted Claude Managed Agents on Kubernetes, getting ready to upgrade from 0.16.0. Dispatcher is stopped, and a session read through our new proxy came back `200`. What's the sequence to bring things back up?**

Put any dispatcher settings into the sandbox values files of both releases, the one that's running and the one you're upgrading to. Apply them using the chart of the running release, and resolve a `.spec.replicas` conflict if one comes up.

Once the settings have applied, start the dispatcher (the component that manages sandboxes) for each environment:

```bash
kubectl -n cma scale deployment cma-dispatcher --replicas=1
```

Run that once per environment, and edit nothing in it except the namespace. The last step is to start your own workers and your clients again.